The `bucket_width` query parameter takes one of three values: `1m`, `1h` or `1d`. On `/v1/organizations/usage_report/messages`, it chooses the time bucket, meaning the fixed interval into which usage data is aggregated. Adding `bucket_width=1h` to a request, for instance, yields hourly usage. This endpoint is the usage half of Claude Platform's legacy Usage and Cost API, which serves Claude Console organizations and requires Admin API credentials. The Usage and Cost Analytics API, in beta, is recommended for new integrations.